# Exercise: find the earliest date for each Claude API log line

An undated log from an agent built on the Claude Messages API contains five notes. Each one names a feature, so each has an earliest possible date. A beta header is a header value that enables a beta feature.

1. The computer use tool issued `triple_click`, then `wait`.
2. The final turn used the `none` option of `tool_choice`.
3. The request reached a remote MCP server directly from the Messages API.
4. The request carried `interleaved-thinking-2025-05-14`.
5. The request carried `fine-grained-tool-streaming-2025-05-14`.

**Solutions**

1. February 24, 2025. Both commands arrived with `computer_20250124`, together with `scroll`, `hold_key`, `left_mouse_down`, and `left_mouse_up`. That tool version required the `computer-use-2025-01-24` beta header.
2. February 27, 2025. The `none` option was added that day, and it kept Claude from calling any tools.
3. May 22, 2025. The MCP connector launched in beta on that date and provided this direct connection.
4. May 22, 2025. This header enabled interleaved thinking, the beta feature that allowed Claude to think in between tool calls.
5. June 11, 2025. This header enabled fine-grained tool streaming, a beta in which tool use parameters were streamed with no buffering and no JSON validation.

If all five notes describe one session, that session happened on or after June 11, 2025. Notes 4 and 5 hold the trap. Both header values end in `2025-05-14`, yet the two features launched on different days, and neither day was May 14.